**Troubleshooting: availability checks for Resumable Messages on Amazon Bedrock (bedrock-runtime)**

**Situation.** Your application calls Claude through Amazon Bedrock (bedrock-runtime), and you want long turns to pause and continue with a resumption token, which is what the Resumable Messages beta provides on the Messages API. Before debugging your resume logic, confirm that the setup is a supported one.

**Check 1: the operation.** Look at whether the code uses Converse. Resumable Messages on bedrock-runtime run through InvokeModel alone, so a Converse integration has to move to InvokeModel to use them.

**Check 2: the AWS environment.** A deployment in AWS GovCloud can't use the feature. Switching from bedrock-runtime to the offering named Amazon Bedrock won't help, because the GovCloud exclusion applies to both.

**Check 3: the model.** The bedrock-runtime beta covers Claude Fable 5.2, Claude Fable 5.1, Claude Fable 5, Claude Mythos 5.2, Claude Mythos 5.1, Claude Opus 5.5, Claude Opus 5, Claude Opus 4.8, Claude Sonnet 5.5, Claude Sonnet 5, and Claude Haiku 5.5. Some near misses are easy to overlook:

- Claude Mythos 5 is on the Amazon Bedrock list but not the bedrock-runtime list.
- Claude Opus 5.6 and Claude Sonnet 5.6 are on neither Bedrock list.
- Claude Fable 5.2 and Claude Mythos 5.2 are fine on bedrock-runtime, but they are missing from the Amazon Bedrock list, which matters if you move in that direction.

If the model you need is a 5.6 release, Claude Platform on AWS lists both Claude Opus 5.6 and Claude Sonnet 5.6 for Resumable Messages, and Microsoft Foundry (hosted on Azure) lists Claude Sonnet 5.6 only of that pair.